**Why the reported score comes from unread cases**

In the `/claude-api hillclimb` workflow, a Claude app is improved over several rounds against a fixed eval. Between rounds an analyzer studies transcripts and proposes the next change. What the analyzer reads determines which scores can be trusted.

It reads closely. The per-round trace files hold the verbatim conversations, and when the lite report is in use, which renders no artifacts and merely links each trace file, the analyzer and the user open attached files directly through their `ref` paths. For that reason each `ref`, such as `v2/out/case_3.html`, is written relative to the flow root under both the lite and the full report.

Close reading has a consequence. An analyzer that sees a failure will fix that failure, because that is its job. Its proposals are fitted to the cases it examined, so a rising score on those cases may show overfitting instead of general improvement. The prompt set is therefore divided so that the reported score comes only from cases the analyzer never read.

No single division suits every eval, since the right one depends on the number of cases. The guideline is to pick the lightest structure that gives a trustworthy held-out number. By default that means a *train* set, whose transcripts the analyzer reads, and a *test* set that is scored every round and never opened. A large set of about 150 or more cases can add a *validation* slice, though the extra bookkeeping is not worth it for most evals. A small set is scored whole with repeated runs, and its scores are marked as directional.